The user feedback setting on Claude Team and Enterprise plans controls the exception to Anthropic's no-training default. By default, Anthropic does not use conversations (inputs and outputs), files or connected data from these accounts to train its models. When a staff member clicks thumbs-up or thumbs-down on a response, though, that conversation is submitted to Anthropic as feedback and may be used to improve Claude. Owners can turn the setting on or off, so an organization should check how its own is set.